Rosa runs IT for a logistics firm of several hundred people who use Claude. Each time the firm adopts a new connector, every employee has to click through a permission screen to link their account, and her help desk fills with questions about whether to approve it.

Enterprise Managed Auth (EMA) for Claude connectors removes that step. It lets an organization connect its users to a developer's MCP server without sending each person through an OAuth consent screen. An administrator sets it up, and from then on Claude connects the organization's users to the connector automatically. The feature is available on Claude Team and Enterprise plans. It also depends on the connector's developer, whose authorization server must accept the signed identity assertions that Claude presents in place of interactive consent. Rosa can look for listings labeled **Auto-connect** in the connector directory.